**Large output that can't be split into pages**

Priya, an urban planner, has a skill that generates one huge map data file. A fragment of it is useless, so serving it in batches makes no sense, yet printing everything risks being cut short: many agent harnesses (the software that runs an agent's tools) truncate tool output beyond a threshold such as 10-30K characters.

For Agent Skills scripts whose output is large and not amenable to pagination, there is an alternative. The script can require the agent to pass an `--output` flag. Its value is either an output file or `-`, which explicitly opts in to stdout.

```bash
python3 scripts/export_map.py --output map.json
python3 scripts/export_map.py --output -
```

With the first command, Priya's script writes to a file. With the second, the data goes to stdout because the agent deliberately asked for it.